**Q: We're moving a Claude Opus 5.6 JSON-output pipeline from the Claude API to Vertex AI. Will our alert on the schema compilation 429 still fire?**

Not if it keys on the 429 status. When an organization runs out of its share of JSON output schema compilation time on Claude Opus 5.6 or Claude Sonnet 5.6, the status code depends on the platform. The Claude API returns a 429, with error code `schema_compilation_rate_limit_exceeded`. Vertex AI and Amazon Bedrock return a 529 for the same condition.

Update the alert to cover 529 before you move. Expect the limit to be more likely on those two platforms, even with one schema, and send requests more slowly there.